**Five mistaken beliefs about configuring the Anthropic Java SDK**

*"An environment variable always beats a JVM property."* The order is the reverse. When `anthropic.baseUrl` and `ANTHROPIC_BASE_URL` are both set, the Java client uses the system property. The same rule holds for `anthropic.apiKey` over `ANTHROPIC_API_KEY` and for `anthropic.authToken` over `ANTHROPIC_AUTH_TOKEN`.

*"Since properties win, the key should go in a `-D` flag."* Other users of the computer might be able to read a command line. A credential set outside the code belongs in its environment variable.

*"`apiKey()` and `authToken()` are two names for one thing."* They take different credentials. `apiKey()` expects a Developer API key, while `authToken()` expects an access token, for example one that Workload Identity Federation issues. Neither option has a default. The base URL does have one, `"https://api.anthropic.com"`, and the `baseUrl()` builder method changes it in code.

*"Without an explicit key or token, nothing works."* A client with no credential at all receives a 401 error from the Claude API. However, `fromEnv()` can locate a credential from a CLI sign-in or from Workload Identity Federation, so setting one by hand is optional.

*"`withOptions()` reconfigures my client."* The method leaves the object it is called on untouched, whether that object is a client or a service. The new settings belong to the returned value, which must be captured:

```java
AnthropicClient client = AnthropicOkHttpClient.fromEnv();

AnthropicClient clientWithOptions = client.withOptions(optionsBuilder -> {
    optionsBuilder.baseUrl("https://example.com");
    optionsBuilder.maxRetries(42);
});
```

After these lines, `client` keeps its earlier base URL and retry setting, and only `clientWithOptions` targets `https://example.com`.